**Self-test with answers: updating Claude Managed Agents agents in the Anthropic Go SDK**

An agent is the versioned configuration (model, system prompt, tools) from which Managed Agents sessions start. The variable `agent` below holds an existing one.

**1. Where does the agent ID go in an update?**
It is the positional argument that follows `ctx` in `client.Beta.Agents.Update`. The struct `anthropic.BetaAgentUpdateParams` carries `Version` and the fields being changed.

**2. What value does `Version` receive, and in what form?**
It receives the agent's existing number, `agent.Version`, wrapped with `anthropic.Int`. A new `System` value is wrapped with `anthropic.String`.

**3. Write the call that makes the agent always write tests, and print the resulting version.**

```go
updatedAgent, err := client.Beta.Agents.Update(ctx, agent.ID, anthropic.BetaAgentUpdateParams{
    Version: anthropic.Int(agent.Version),
    System:  anthropic.String("You are a helpful coding agent. Always write tests."),
})
if err != nil {
    panic(err)
}
fmt.Printf("New version: %d\n", updatedAgent.Version)
```

**4. Print each version's number and update time.**

```go
iter := client.Beta.Agents.Versions.ListAutoPaging(ctx, agent.ID, anthropic.BetaAgentVersionListParams{})
for iter.Next() {
    version := iter.Current()
    fmt.Printf("Version %d: %s\n", version.Version, version.UpdatedAt.Format(time.RFC3339))
}
if err := iter.Err(); err != nil {
    panic(err)
}
```

`iter.Next()` drives the loop, `iter.Current()` supplies the version, and `UpdatedAt` is formatted with `time.RFC3339`.

**5. Sort these beta methods by the ID that they take: `Send`, `Update`, `Archive`, `Versions.ListAutoPaging`.**
`Send` is the only one that takes a session ID; it lives under `client.Beta.Sessions.Events`. The remaining three are agent lifecycle calls under `client.Beta.Agents`, and each expects an agent ID.